Two developers at a bicycle-share operator wrote scripts that mark Claude projects by city. Priya's script works. Tom rewrote the HTTP layer from scratch, and now every call in his version comes back `404`, even though both scripts use the same Admin API key.

The scripts call the Admin API endpoints for project tags, which are in beta. These endpoints need the beta header value `ce-project-tags-2026-10-09` on every request, and a request that omits it gets a `404` error. Tom's rewrite dropped the header, so what looked like a wrong URL was really an endpoint that wasn't available to his requests.

He should set the header once in the shared code that builds requests, so that reads and writes both carry it. To confirm the repair, he can list the organization's tag keys with the same key and headers and see whether the `404` is gone.